Product signals count as first-party, community signals as second-party, and intent signals as third-party. Before an account plan is written, Claude is told to collect all of these that are available, together with CRM data, scores and research from RoomieAI, so that it has a complete overview of the account. It does this by following the account-research skill, which is step 1 of the Common Room plugin's `generate-account-plan` command in Anthropic's knowledge-work-plugins repository.